**I've got one interview sitting in Dropbox, another on my laptop, and a Teams call coming up tomorrow. Can the Scriptivox plugin for Claude deal with all three, or do I have to upload everything by hand?**

All three cases are covered, each by a different route. For the Dropbox interview, ask Claude to transcribe the link; Google Drive links work the same way. For the file on your laptop, drop it into the upload box that Scriptivox provides in the chat. For tomorrow's call, send a bot to record it. The Scriptivox bot records calls on Zoom, Google Meet, Teams and Webex, so your Teams meeting is included. Only the laptop file needs a manual upload.